**Create a skill**, **Upload skill** and **Save skill** are the labels that Claude Desktop versions earlier than 19.39161.0 show to Claude for Government users who add skills, the instruction sets that Claude loads when a task matches. They stand in for **Create a plugin** (write a skill), **Upload plugin** (upload a skill file) and **Save plugin** (save a `SKILL.md` file that Claude shows in Chat), in that order.